An organization that already exports OpenTelemetry data does not have to switch that export off in order to pull Claude Cowork and Claude Code session records. The two can run side by side, according to Anthropic's announcement of August 11, 2026. No infrastructure is required from the organization for the service that supplies those records, Claude's Compliance API.